**Q: Server routes in the assistant-ui Managed Agents quickstart: what are they, and what does each one call?**

Anthropic's assistant-ui quickstart puts these routes between the browser and Claude Managed Agents:

| Route | Purpose |
|---|---|
| `/api/sessions` | list, create and archive against `/v1/sessions` |
| `/api/sessions/{id}/events` | replay from `/v1/sessions/{id}/events` |
| `/api/sessions/{id}/stream` | SSE (server-sent events) for the session event stream, opened first |
| `/api/sessions/{id}/messages` | sends `user.message` |
| `/api/sessions/{id}/confirm` | sends `user.tool_confirmation` |
| `/api/sessions/{id}/files` | uploads through the Files API plus `resources.add` |

The first two routes serve the sidebar, and the rest serve the thread. The `confirm` route carries the answer from the Allow/Deny gate on the `bash` card.